**Cloud vendor profile** is the **Credential kind** that makes Claude Desktop on 3P (third-party inference) authenticate to Amazon Bedrock with a named AWS profile. The administrator enters an **AWS region**, for example `us-west-2`, and an **AWS profile name**, for example `claude-desktop`. **AWS config directory** is filled in only when the directory is not `~/.aws`. Three further fields are optional: **AWS CLI path**, **Bedrock base URL** and **Bedrock service tier**.